Marta, in-house M&A counsel at a manufacturer, was setting up her tools for an acquisition and wanted to know which work she would have to start herself and which would happen while she sat in negotiations all day.

The Corporate Counsel Plugin (corporate-legal) in Anthropic's claude-for-legal repository divides its work into two kinds. Commands run when she invokes them, and they are meant for the time she is working a matter. Typing this one, for example, gives her a closing checklist showing what is blocking and the critical path:

```
/corporate-legal:closing-checklist
```

Agents run on a schedule instead. The plugin's README describes them as being "for what moves while you're not looking." The agent it lists is dataroom-watcher, which checks the deal's virtual data room for new uploads, weekly by default. So Marta types commands for the tasks in front of her, and the scheduled agent covers changes between her sessions.